A makerspace runs the authorization server for its 3D-printer queue on AWS and is adding registration for members who find its connector in Claude. The engineer asks how that server proves that it speaks for the makerspace's app.

For sign-up from a connector, an OAuth app that is a confidential client needs a way for the authorization server to authenticate as the app. Options include a client secret and client assertions from AWS, Google Cloud or Kubernetes. Client assertions from AWS fit this setup.

Having the credential is one part. The engineer also sets up the app's client authentication so that it accepts the authorization server too, alongside whatever already authenticates as the app. This step applies to confidential clients. Signing in with Claude is a Beta Service, and its endpoints, parameters and behavior can change during the beta.